**Q: Porting a Python Claude app to TypeScript, and maybe Ruby later. `with state:` obviously won't carry over, so what replaces it for refusal fallback?**

**A:** A request option replaces it in both languages. The client-side refusal fallback middleware (beta) retries refused requests on fallback models, and each SDK pairs it with a state object.

Your Python code uses `BetaRefusalFallbackMiddleware`, creates the state with `BetaFallbackState()`, and passes it through `with state:`.

TypeScript names the middleware `betaRefusalFallbackMiddleware()`, with a lowercase first letter. Create the state with `new BetaFallbackState()` and pass it as the `fallbackState` request option.

Ruby namespaces both names: `Anthropic::BetaRefusalFallbackMiddleware` and `Anthropic::BetaFallbackState.new`. The state goes in as `request_options: {fallback_state: state}`, with the key in snake case.